Claude Tag can report on the escalation queue whenever someone asks. In a support team's escalations channel, Claude can summarize what was posted over any period and say which escalations still need a person. The request can name the kind of escalation the team takes first, such as "host-side" in Claude Academy's example, swapped for the team's own category.